A knitting-pattern helper tidies its chat log before every call to Claude Haiku 5.5: it reformats old assistant replies and fixes typos in earlier user messages. Some requests now fail with a 400 error.

Claude Haiku 5.5 has preserved thinking, which ties each thinking block (reasoning from an earlier turn) to the content that preceded it. To keep those blocks valid, the history has to be append-only:

- Send assistant turns back exactly as the Claude API returned them.
- Put new content only at the end.
- Leave `system`, `tools` and earlier messages untouched.

Cosmetic edits belong in a display copy, separate from what is sent. Claude Code can look for offending code: run `claude update`, then enter this prompt in the repository that builds the requests.

```text
/claude-api preserved-thinking-migration
```